# Comparing the Status Labels in Default Attack Surface Reduction

Several labels appear in the output of Stage 1 (Default Attack Surface Reduction) of the attack-surface-analysis skill in the Claude Security plugin for Claude Code. A *candidate* is code reachable by default but unused by default functionality, a *gate* is a patch that blocks it, and a *clean agent* is a separate agent that tests claims adversarially.

| Label | Applies to | Cause | Consequence |
|---|---|---|---|
| unproven | candidate | The reachability trace could not be completed | Excluded from every claim and count; the report names the blocker |
| `waiting-` | gate patch | It changes behavior for some non-default configuration | Claude pauses and asks the user before including it |
| `refuted-` | gate patch | Its zero-behavior-change claim was refuted | Dropped or reworked; the report names it as not to be applied |
| `unresolved-` | gate patch | The gate was left unresolved | Delivered, but counted nowhere |
| unverified | every gate | Claude runs nothing | Holds until the user has run the regression suite |

The `waiting-` name covers a gate that refuses input accepted today in three situations: a default install uses that input's handler too, no option readmits the input, or the target's own files name an older client that sent it.

A `refuted-` file keeps that name whether the gate is dropped or reworked. A reworked version is a new patch file, and a fresh clean agent receives its claim. Only confirmed candidates enter the report and the counts, while refuted and unresolved items are recorded separately.

The unverified label applies to all gates because the suite is only delivered, never executed by Claude. It arrives as regression.patch, which adds files under a new attack-surface-regression/ folder with a README covering a run on the ungated install and then a run with the gates applied.